**Own certs, no setup token, intercepting proxy. Any Docker builds for the MCP tunnel?**

One at most. For a Claude Enterprise MCP tunnel that runs on your own certificates with no setup token, the answer follows from what the forward proxy inspects. If it inspects all connections, add its CA certificate to `tunnel-client` and leave `tunnel-gateway` alone. If the tunnel client is exempt from inspection, build nothing and move directly to configuring the forward proxy with your network team.

Check how the install began, though. A running install whose CA came from the setup component counts as a setup token install even after the token is revoked, so it follows different rules.